Rubén Vega heard at a conference about a newly published archaeal genome and asked Claude to find its proteins through a database plugin. Nothing from that genome came back, and he wondered whether he had phrased the request badly.

The likely explanation lies in how mgdb, the metagenomic database plugin for Claude, holds its data. The data is a fixed snapshot, and genomes released after early February 2026 are not included. If the genome Rubén heard about came out after that point, mgdb will not contain it, however the search is worded. He checks the genome's release date before concluding anything from the missing result.